Claude Opus 5.6 and Claude Opus 5.5 cost $2 / MTok for input and $10 / MTok for output when requests go through the Message Batches API, which handles Claude API Messages requests asynchronously. MTok stands for million tokens. Claude Opus 5, Claude Opus 4.8, Claude Opus 4.7, Claude Opus 4.6 and Claude Opus 4.5 each carry a batch price of $2.50 / MTok for input and $12.50 / MTok for output.